**End to end, what are the steps from a PDF on disk to something Claude can read in a message?**

*Java developer, new to the platform. I have a product manual and would like the overall shape.*

There are two steps with the Claude Files API. First, upload the PDF, which returns a `FileMetadata` holding the file's ID. Second, build a `DocumentBlockParam`, the document block that references the file in a message, using that ID:

```java
import com.anthropic.models.files.FileMetadata;
import com.anthropic.models.files.FileUploadParams;
import com.anthropic.models.messages.DocumentBlockParam;
import java.nio.file.Paths;

FileMetadata meta = client.files().upload(
    FileUploadParams.builder()
        .file(Paths.get("/path/to/doc.pdf"))
        .build());

DocumentBlockParam doc = DocumentBlockParam.builder()
    .fileSource(meta.id())
    .build();
```

Here `client` is your Claude Java SDK client. The Files API is out of beta, so `client.files()` takes no beta header, provided you use SDK 2.56.0 or later. If you set an expiry on the upload, a message referencing the file after it expires fails.